**Am I right that with the QuickDesign skill, Claude will retry a bad hand on its own before checking in with me?**

That's right, within a small limit. The skill, part of the `quickdesign` plugin in anthropics/claude-plugins-community, covers hand and wrist hallucinations in Nano Banana 2 images, such as six-finger grips or severed wrists on a subject holding a partially occluded prop. For those, it tells Claude to use 1–2 silent regenerations, meaning fresh attempts made without asking, before paging the user. The skill's reasoning weighs two costs: a regeneration at about 12 credits is cheap, while the user's attention is not.